**The `embeddings` attribute on an `embed()` result**

The `embeddings` attribute is where the `voyageai` Python client puts its output. `embed()` returns an object, and this attribute on it is a list holding one vector for every input text.

```python
import voyageai

vo = voyageai.Client()
texts = ["Sample text 1", "Sample text 2"]
result = vo.embed(texts, model="voyage-4", input_type="document")
print(result.embeddings[0])
print(result.embeddings[1])
```

With Voyage AI's `voyage-4` model called this way, the list has two entries. Each entry consists of 1024 floating-point numbers: the first printed line is the vector for "Sample text 1" and the second is the vector for "Sample text 2".